**I already have one Google Calendar hooked up to Claude. Where do I click to get a second one in?**

Go to Customize in Claude, open Google Calendar there, and choose **Add another account**. Gmail and Google Drive follow the same path: open whichever one you want in Customize and pick **Add another account**. Once more than one calendar account is connected, you can ask Claude in a single chat to find a time that works across your calendars. Connecting multiple Google accounts is a beta feature on the Free, Pro, and Max plans.